**Q: My spreadsheet compares Claude versions by token usage, and the recent ones look worse across the board. Am I measuring this right?**

Your metric is tilted against the newer models. On Claude 4.7 and later models, the same text takes about 30% more tokens, so any per-token comparison with an earlier model makes the newer one look more expensive by construction.

Switch the column to cost per solved task: the total spent, failed attempts included, divided by the tasks completed successfully. On that measure, most upgrades in Anthropic's coding benchmarks came out cheaper. Claude Sonnet 4.6 to Claude Sonnet 5, for instance, cost 16% less per solved task on the SWE-bench Pro subset at default effort while scoring 5 points higher.